An `access_policies` statement in the Claude Office add-in does exactly what it says and implies nothing more. Denying `addin.access` on `open_file` for a label keeps the add-in off that document while it is open, but it does not stop the document from being uploaded into a different document. The reverse also holds: an upload block doesn't stop the add-in from running on the open file. To block a label in all its forms, an admin writes two statements, one on `open_file` and one on `uploaded_file`.